**Q: I'd like to try the advisor tool beta on the Claude Platform. What are the setup steps, and how should I check whether it helps?**

The advisor tool lets an executor model (Sonnet or Haiku) consult Opus for guidance during a task. At the beta launch on April 9, 2026, Anthropic gave three steps:

1. Add the beta feature header `anthropic-beta: advisor-tool-2026-03-01`.
2. Add the `advisor_20260301` tool to your Messages API request.
3. Modify your system prompt based on your use case.

For evaluation, Anthropic recommends running your existing eval suite against three configurations: Sonnet solo, a Sonnet executor with an Opus advisor, and Opus solo. That places the advisor pairing next to each model working alone on your own tasks.